Given a Foundry resource name, a Foundry API key and a skill ID, this curl command returns the versions of that skill:

```bash
curl https://$ANTHROPIC_FOUNDRY_RESOURCE.services.ai.azure.com/anthropic/v1/skills/$SKILL_ID/versions \
    -H 'anthropic-version: 2026-10-21' \
    -H "api-key: $ANTHROPIC_FOUNDRY_API_KEY"
```

The resource name forms the first part of the `services.ai.azure.com` host, and the key is passed in a header called `api-key`. That header is how the List Skill Versions request of the Claude API is authenticated on Microsoft Foundry.